**New to the Claude API here. I'm estimating costs for Claude Fable 5 and a couple of other models, and I keep hearing that batching and caching change the numbers. Where do I see all the rates together?**

Open the Pricing page of the Claude Platform documentation at https://platform.claude.com/docs/en/about-claude/pricing. It carries the full price list for Claude models, with batch discounts and prompt caching rates included.

For Claude Fable 5, input costs $10 per MTok (million tokens) and output costs $50 per MTok. The Batch API takes 50% off both. A 5m cache write is $12.50 per MTok, a 1h cache write is $20, and a cache read is $1. Look up each other model separately, since cache read rates differ by model: 10% of base input on Claude Fable 5, but 2.5% on Claude Fable 5.2.